Two pieces of text repeat on nearly every call from a bird-identification tutor: its long standing instructions, and the recap of earlier conversation that Claude wrote. The developer wants both cached.

The recap comes from threshold compaction, a Claude Messages API beta (`compact-2026-01-12`) that summarizes older context into a `compaction` block at a token threshold. It works with prompt caching through the breakpoint `"cache_control": {"type": "ephemeral"}`, which can go in two places. Placed at the end of the system prompt, it caches that prompt separately from the conversation. Placed on the `compaction` block inside the `assistant` message, it caches the summary:

```json
{
  "role": "assistant",
  "content": [
    {
      "type": "compaction",
      "content": "[summary text]",
      "cache_control": { "type": "ephemeral" }
    },
    { "type": "text", "text": "Back to the warbler you described..." }
  ]
}
```